Yusuf is wiring up the server for a hardware-store cart that renders in Claude. Each time the cart is shown, he wants the response to carry a marker so that older carts can switch themselves off.

That marker is the election key of MCP App instance supersession. He registers the tool with `registerAppTool` from `@modelcontextprotocol/ext-apps/server` and returns the key, a `createdAt` timestamp plus a `seq` counter, in `structuredContent` alongside the normal tool output. In this TypeScript example, `server` is his existing MCP server:

```ts
import { registerAppTool } from "@modelcontextprotocol/ext-apps/server";
import { z } from "zod";

let callSeq = 0;

registerAppTool(
  server,
  "show_cart",
  {
    title: "Show cart",
    description: "Render the user's shopping cart as an interactive widget.",
    inputSchema: { items: z.array(z.string()).optional() },
    _meta: { ui: { resourceUri: "ui://cart-demo/cart.html" } },
  },
  async ({ items }) => {
    const list = items ?? [];
    const seq = ++callSeq;
    const createdAt = Date.now();
    return {
      content: [{ type: "text", text: `Cart rendered with ${list.length} item(s).` }],
      structuredContent: { items: list, seq, createdAt },
    };
  },
);
```

The per-process `callSeq` counter is fine for a demo. In production, he should derive the key from something durable, such as a database row ID.